**Q: Aren't citations in Claude's answers purely cosmetic? I figured they make a research summary look credible and do nothing for accuracy.**

They have a practical job when you use them to check the output. Verifying claims with citations is one of Anthropic's listed techniques for minimizing hallucinations, meaning false or unsupported statements, in what Claude produces. The important word is "verifying": for your research summary, each claim gets checked against a citation that backs it up.

Citation checking sits alongside two other techniques with the same goal. One is allowing Claude to express uncertainty, and the other is grounding its responses in direct quotes. You can apply all three to the same summary feature.